An online bookstore upgraded the self-hosted Managed Agents server behind its catalog-cleanup agents, expecting to see session risk reviews in the console. Nothing appeared, and the startup log contains `the database has not applied`.

This message means risk detection, the feature that checks sessions and flags risky ones, is waiting on the database migration. The fix is to run the migration again, and the method depends on the deployment.

On Kubernetes, apply the change, which runs the migration for you.

On Docker Compose, run these two commands in order:

```
docker compose up -d
docker compose restart cma-server
```

Use a terminal with no `ANTHROPIC_`, `CMA_`, `SSL_CERT_`, or proxy variables set, and keep the same `COMPOSE_FILE` value or `-f` options that started the stack.

For any other deployment, run the migration command yourself and then restart the servers:

```
cma-server migrate
```